A kept `.env` file has to describe the new tunnel when you replace a compromised Claude Enterprise MCP tunnel on Docker Compose. After the Owner creates that tunnel and before you install, set `TUNNEL_ID` to its ID and `TUNNEL_DOMAIN` to its domain. Skip the commands in "Prepare the deployment directory" and run this in your directory instead:

```bash
sudo install -d -m 0700 -o 65532 -g 65532 data
```

An `.env` from a tunnel whose banner said "This is a beta tunnel" can't be kept.